**Worked example: a learned cache-eviction algorithm**

The `/ip-legal:invention-intake` skill, part of the ip-legal plugin in Anthropic's claude-for-legal repository, gives this sample invocation:

```
/ip-legal:invention-intake "a new cache-eviction algorithm that uses a learned model rather than LRU; conceived Q1 this year, not yet disclosed, engineering prototype in internal staging"
```

Two of the skill's six screens bear closely on an AI/ML disclosure like this one.

**Screen 3, § 101 eligibility.** The result turns on what is claimed. Suppose that the claim says only that a model predicts which entry to evict. The skill red-flags (🔴) an AI/ML invention whose claim is the function, such as recommend, classify or predict, without the specific technical means that improves how the computer performs it. Now suppose that the inventors describe a new architecture or a new training technique. That matches a green flag (✓): a technical improvement to the computer itself, a category that also covers new hardware/software interfaces and security mechanisms. The other green flags are specific technical means in place of mere results, and an improvement to a technical field like compression, cryptography, robotics or image processing with the means described.

**Screen 5, detectability.** Here the skill asks whether a competitor's infringement would be noticeable. If the algorithm runs server-side with no observable output pattern, it draws a 🔴. ML training techniques and training data composition are on the same low-detectability list, along with internal manufacturing processes and data-pipeline or analytics methods inside a competitor's infrastructure.

A new training technique can therefore earn ✓ on Screen 3 and 🔴 on Screen 5. The skill's view is that patenting an undetectable invention gives it to competitors for an unenforceable asset, so trade-secret protection may be better. Claude flags the patent-vs-trade-secret decision and routes it to the practice profile's owner of trade-secret classification.